`mcpFileDownloadsEnabled` ("Allow file downloads from managed MCP servers") is a boolean key of Claude Desktop on 3P (third-party deployments), available since 19.28495.0. It saves the files that tools of managed MCP servers return, so that Claude and the user can open them. It covers the `http` entries of `managedMcpServers`. Files come only from the server's host, or from one that sessions may reach under `allowedEgressHosts`. The risk: Claude reads files that the server chose, and a hostile server can hide instructions in them.